A retired accountant has just added a government data tool to Claude and wants to check a claim about federal spending that he heard at dinner. He isn't sure how to tell Claude to draw on the tool for his question.

For the USAFacts Government Data Connector, the instruction is short: start any prompt with "use usafacts". The question follows those two words. His prompt could read:

```
use usafacts Where does federal spending go, and which agencies spend the most?
```

The connector links Claude to government data organized and maintained by USAFacts. The same opening phrase works for the other topics it covers, such as unemployment, housing, inflation and the national debt.